**I only care about camera control in my Zoom Meeting SDK event handler. Which unrelated video callbacks do I still have to stub out?**

The Zoom plugin's `CameraControlManager` example treats the rest of the `IMeetingVideoCtrlEvent` interface as required and implements it with empty bodies. Beyond the camera control callbacks and the three video order callbacks (`onHostVideoOrderUpdated`, `onLocalVideoOrderUpdated` and `onFollowHostVideoOrderChanged`), the example stubs seven more, covering video status, spotlight, host start-video requests, active users, quality and alpha channel:

```cpp
void onUserVideoStatusChange(unsigned int userId, VideoStatus status) override {}
void onSpotlightedUserListChangeNotification(IList<unsigned int>* lst) override {}
void onHostRequestStartVideo(IRequestStartVideoHandler* handler) override {}
void onActiveSpeakerVideoUserChanged(unsigned int userid) override {}
void onActiveVideoUserChanged(unsigned int userid) override {}
void onUserVideoQualityChanged(VideoConnectionQuality quality, unsigned int userid) override {}
void onVideoAlphaChannelStatusChanged(bool isAlphaModeOn) override {}
```